**Reader's column: writing a course report on Claude Fable 5.2**

*A student asks:* "My report covers how Claude Fable 5.2 is evaluated and offered to the public. Which primary material can I cite?"

Begin with the system card. Anthropic uses it to present safety evaluations and deployment decisions, and the card for Claude Fable 5.2 is a joint one that includes Claude Mythos 5.2. That second model shares the specifications and pricing of Claude Fable 5.2 and is offered only to organizations verified through Anthropic's verification programs. When you quote the card, note which of the two models a passage concerns.

Next, cite the system prompt. The text that Claude Fable 5.2 runs with on claude.ai and in the Claude apps is public, and it sits in the release notes area of the Claude Platform documentation. Describe it with that scope attached: it is the prompt for claude.ai and the Claude apps.

Your report can also mention two facts about how developers meet the model, whose ID on the Claude API is `claude-fable-5-2`. The first concerns data. Thirty-day retention is required for Claude Fable 5.2, and legacy zero data retention (Legacy ZDR) doesn't cover it except where Anthropic has expressly authorized that. The second concerns classifier refusals, cases where a classifier declines a request. Anthropic directs Claude Fable 5.2 developers to its Refusals and fallback documentation, which explains how to handle such a refusal and retry on another Claude model.